The night before a product launch, an AV technician named Rosa needs to check how the keynote is set up to be broadcast live, then change those settings through her team's internal tool. In the Zoom Events API this is the session's livestream configuration, and both reading and editing it use one path. The partner-built Zoom plugin for Claude gives the pair as follows:

```
GET   /zoom_events/events/{eventId}/sessions/{sessionId}/livestream
PATCH /zoom_events/events/{eventId}/sessions/{sessionId}/livestream
```

Rosa's tool calls GET, operation `getSessionLivestreamConfiguration`, to show the current configuration. It sends her changes with PATCH, operation `UpdateSessionLivestreamConfiguration`. The capitalization differs between the two IDs: the read operation starts with a lowercase "get", and the update operation starts with an uppercase "Update".